**Q: Went looking for a Safety Case summary from six weeks ago in our EFS bucket. Gone. Bug?**

That's expected behavior. The setup file for customer-owned storage in Enterprise Frontier Safeguards (EFS, in beta) adds lifecycle rules to your Amazon S3 bucket, and one of them expires Safety Case summaries after 28 days. Transcripts follow the same schedule.

Bucket versioning extends this only slightly, because the earlier versions of those files are deleted 3 days later. A summary or Transcript that is six weeks old is past both points. Other Safety Case files fall under a different, much longer rule of 2,555 days.